# Worked example: filling a gap after a memory import in Claude's older Settings layout

Marta uses Claude on the web with a Pro plan. Her app has the older Settings layout and lists Memory under Settings > Capabilities, which means she is on the legacy memory experience. Two days ago she imported her memories from another AI provider. The pasted text covered her data-analysis projects, the programming languages she uses, and the fact that she is training for a marathon.

**Viewing the result.** Marta opens Settings > Capabilities and clicks "View and manage memory," the older layout's path to saved memory. Her projects and languages are there. The marathon is missing.

**Explaining the gap.** Claude's memory is built around work-related topics so that Claude collaborates more effectively, and imported personal details with no connection to work may be dropped. Marathon training fits that description.

**Adding the detail.** Marta wants Claude to know about her training anyway. From the same place, Settings > Capabilities and "View and manage memory," she adds it as an edit.

**A second question.** Marta also uses Claude Duet, and she looks through her saved memory for its working notes because she wants to clear them. They don't appear, since this view excludes Claude Duet's working notes. To remove them, she deletes her Claude Duet data.